An IT administrator keeps an inventory of what each Claude connector exposes before colleagues begin using it. The regulatory team has asked for Insira's connector, and he needs the exact names and number of tools to enter in his record.

For Cortellis Regulatory Intelligence, the entry is short. The connector's listing in the Claude marketplace on claude.com shows one item under its Tools heading:

`Cortellis_Regulatory_Intelligence_Agent`

The name is written with underscores between its four capitalized words, and it is the only tool listed. Beside it, he can note what the listing says of the connector as a whole: the Cortellis Regulatory MCP connects Claude to Insira's global regulatory content and answers natural language questions with references to authoritative regulatory sources.